An agent in Claude Managed Agents that names no geography takes the workspace's default inference geo, request by request. To have its sessions served from one chosen geography regardless of that default, the agent is pinned, and a particular session that should run elsewhere overrides the pin at session creation. The pin is the `inference_geo` value in the agent's model configuration, which differs from the Messages API, where the same parameter is set on each request. Claude 4.6 and later models support it.